**A colleague said HIPAA status in Claude Managed Agents is decided feature by feature, so GitHub mounting might differ from the rest. True?**

That's mistaken. Claude Managed Agents is not eligible for HIPAA, and the status applies to all Managed Agents sub-features. GitHub access, which covers mounting a repository in the session sandbox and connecting the GitHub MCP server for pull requests, is one of those sub-features, so it is not eligible either. The applicable endpoints are `/v1/agents`, `/v1/sessions` and `/v1/environments`.

Your colleague may be thinking of zero data retention (ZDR), which has an exception for self-hosted Managed Agents under Legacy ZDR. That exception is stated for ZDR, not HIPAA. GitHub access is in beta under the `managed-agents-2026-04-01` header.